# Decision guide: which Claude Tag access control fits the goal?

Admin controls for Claude Tag, Claude's presence in Slack, answer either "who can use it" or "where does it work".

**Only people in certain roles should use Claude.** This needs the Enterprise plan and its **Restrict to roles with Claude Tag access** toggle. On Team, roles can't be used this way. **Restrict to your organization** is the sole restriction there, limiting use to Slack users with a Claude account in the organization (it doesn't always require sign-in in Slack Connect channels).

**Only people with company email domains should link accounts.** Use **Restrict to your verified domains**, found under **Access** on the **Slack** page's **Advanced** tab. It appears on Enterprise plans when the organization belongs to a parent enterprise organization, and an Owner must change it. A Slack user whose profile email is outside the enterprise's verified domains, which all organizations under the enterprise share, has their sign-in refused. Note the side effect: enabling it in any single organization also prevents Slack users on a verified domain from linking a Claude account to organizations outside the enterprise.

**Several workspaces sit in one Slack Enterprise Grid.** Set access in the Claude organization each workspace is paired to, because that organization's settings are the ones the workspace follows. Channels shared between workspaces paired to different organizations are a separate case.

**The question is location, not people.** Work with scopes. A scope is a channel, a workspace, or the whole organization. Each has a page under **Claude's access > Channels**, and the **Slack** page carries the organization-wide settings. When that page's **General** tab shows **Respond in channels** rather than **Respond in all channels**, one on-or-off switch stands in for the per-scope switches and version settings.